# Review comments on a draft rollout plan for Claude Desktop on 3P

The plan covers Claude Desktop on third-party (3P) 20.12914.0 or later. It refers to `audit.jsonl`, the log that the app writes for sessions in the Claude tab that run on the device, and to memory, the Markdown notes that Claude saves about the user.

> "Use `otlpContentCapture` to limit what `audit.jsonl` records."

Remove this. No configuration key, that one included, disables the file or alters its contents. The file is unencrypted and the app never sends it off the device, so full-disk encryption is what protects it at rest.

> "Treat `audit.jsonl` as our retained audit trail."

The file is deleted along with its session, and by default a session lasts until the user deletes it. Use the OpenTelemetry export to your own collector instead.

> "The app verifies the signatures and detects any removal."

It doesn't check them. Entries carry a keyed hash (HMAC), linked to earlier signed entries, only when a signing key exists in `.audit-key` beside the log, and otherwise they are unsigned. Entries cut from the end of the file go unrevealed.

> "Every memory note is screened for planted instructions."

The check, run by a Claude model on your inference provider before Claude saves a note in the Claude tab, skips notes that users type themselves, imported notes, and the memory of Code sessions.

> "An unscreened note is never saved."

A note that fails is dropped. If the check doesn't finish within 10 seconds or the provider returns an error, the note is saved unless `skillScanningEnabled` is `true`.